A private address, a plain `http` URL or a non-default port each keeps an MCP server from qualifying for access by agent identity from Claude Managed Agents. The URL has to be public, use `https`, and stay on the default port. The transport has to be streamable HTTP, and MCP authorization has to be implemented. These are the MCP server prerequisites for workload authorization grants, the JWTs that Anthropic exchanges for access tokens in a beta offered by request.